**Q: Braintrust had already launched plain-language candidate search when Anthropic wrote it up, correct?**

Not at that point. Anthropic's case study of Braintrust, the AI-powered recruiting platform, described Semantic Search as a feature in development. The feature lets recruiters search for candidates using natural language queries instead of rigid filters. It was listed as one of three key features into which Braintrust integrated Claude. The other two were AIR (AI Recruiter), which conducts initial screening interviews, and the Job Description Generator, which helps clients create job postings.